A staged launch of unified Claude, which merges chat and Cowork in Claude Enterprise, involves two dates: one for a pilot group or team, and a later one for everyone else. Admins can communicate both in an email that has blanks for them, and a briefer heads-up version is available for posting in an internal messaging tool. The two versions make up the announcement template in Claude Academy's end-user rollout kit.